No ack reaches the CMA work queue until the sandbox pod has actually collected its item. A pod that stays silent through the handoff wait causes the item to go back to the queue for redelivery, under a reclaim window twice as long as that wait. Should a redelivered item turn out to be held by its pod already, the ack is immediate. Successful collection also stamps the claim with `anthropic.com/last-active`. Collection means the pod's `fetch` container calling `GET /work-item` on `cma-dispatcher`, the dispatcher in anthropics/anthropic-cli.